One policy can cover both steps of getting Access Transparency events, the log of Anthropic personnel viewing an organization's content, on Claude Platform on AWS. The first step is switching on the Compliance API toggle, which IAM permits through `UpdateComplianceSettings`. The second is reading the Activity Feed, which IAM permits through `ListComplianceActivities`. The policy that includes the pair is named `AnthropicFullAccess`.